At the start of every close, an assistant controller pastes the same three things into Claude Cowork: how the company translates currencies, how large a difference has to be before it matters, and the layout for journal entries. She stores them in a notes file and once forgot to include the threshold.

A Cowork project removes that routine. She creates the project from her intercompany folder, the one Cowork reads its reconciliation files from and writes its results back to. With the project in place, the FX policy, the materiality threshold and the JE (journal entry) template stay attached every close. When April arrives, she adds the new subledger exports and asks for the reconciliation, and those three standing items are already there without being supplied again from her notes.